A Helm gateway pod of a Claude Enterprise MCP tunnel that stays under `2/2` in the `READY` column matches the troubleshooting case called "A rollout doesn't finish". Pod readiness also affects how you read capacity messages. An older `at capacity` line from a Helm pod at `2/2` needs no follow-up, while any other such line in the tunnel client's log leads to "The tunnel is at capacity".